Priya has inherited responsibility for a plugin catalog's automated checks and wants a working example of how validation, version upkeep and safety review can be split into separate pieces. The GitHub repository anthropics/claude-plugins-community has one in its `.github/actions` directory, which holds three composite actions for plugin marketplace CI that are meant to work as a system.

`validate-plugins` is the gate, `bump-plugin-shas` is the maintenance loop, and `scan-plugins` is the policy layer. Each covers one job: checking the marketplace and changed plugins, refreshing stale external commit SHAs, and reviewing changed external plugins for safety.

Priya should weigh one warning before depending on them. The README of anthropics/claude-plugins-community marks the repository as deprecated and says it will be archived and then deleted.